**`AnthropicRolesAssumeWithExternalIdAndPurpose` for the transcripts and review roles**

`AnthropicRolesAssumeWithExternalIdAndPurpose` is the trust statement that allows Anthropic to call `sts:AssumeRole` on the transcripts and review roles in the Enterprise Frontier Safeguards (EFS) Terraform file for a customer-held Amazon S3 bucket on Claude Platform. The AWS organization ID, external ID and source identity must match. The caller's ARN must fit the role's own caller pattern and must not match the pathed-roles pattern. A sibling statement, `AnthropicRolesNameTheirPurpose`, allows `sts:SetSourceIdentity` on the same conditions without the external ID.

```hcl
Condition = {
  StringEquals = {
    "aws:PrincipalOrgID" = local.anthropic_aws_organization_id
    "sts:ExternalId"     = local.external_id
    "sts:SourceIdentity" = each.value.source_identities
  }
  ArnLike = {
    "aws:PrincipalArn" = each.value.caller_pattern
  }
  ArnNotLike = {
    "aws:PrincipalArn" = local.pathed_roles
  }
}
```